# Questions from a defense-side associate about the litigation-legal chronology skill

*These answers describe the chronology skill in the litigation-legal plugin of Anthropic's anthropics/claude-for-legal repository.*

**I have a Bates-numbered production. Which mode handles it?**
The `--documents` mode, which is the default for firm associates and paralegals. It takes the case theory from the configuration and extracts events from a Bates-numbered production, an eDiscovery export or a custodial file set. The result sets out what the documents show and cites them by Bates number.

**The production came through US discovery. Does the skill say anything about that?**
Yes. According to the skill, a protective order or Rule 26(c) may restrict how discovered documents are used, and it tells you to check the order. For jurisdictions other than the US and England and Wales, it says that comparable limits are common and that the local rule is the thing to consult.

**What if the documents were disclosed in English proceedings?**
The skill points to CPR 31.22 and the implied undertaking. It states that disclosed documents may serve only the proceedings in which they were disclosed, except where the court permits otherwise, the disclosing party agrees, or the document has been read in open court. It describes unpermitted use for another matter, another claim or a commercial purpose as a contempt.

**We act for the defendant. What will the top tag, 🔴, pick out?**
Under the defense framing it picks out three kinds of event: those that break a claim element (failure of causation, notice or reliance), those that open a statute-of-limitations or jurisdictional defense, and those that back an affirmative defense such as release, waiver, assumption of risk or comparative fault.

**And the other two tags?**
Events that weaken the plaintiff's narrative get 🟡. Background events get ⚪.